After running a sample chat project for an afternoon, a backend engineer called Hye-jin wants to find the code that talks to the agent and the code that holds conversations. She would rather not open every file to find them.

In the Simple Chat App demo from anthropics/claude-agent-sdk-demos, the backend is five files in the `server/` directory:

```
server/
├── server.ts
├── ai-client.ts
├── session.ts
├── chat-store.ts
└── types.ts
```

Each has its own job. `server.ts` is the Express server and covers both REST and WebSocket. `ai-client.ts` is the wrapper around the Claude Agent SDK. Chat session management is in `session.ts`, the in-memory chat storage is in `chat-store.ts`, and the TypeScript types are in `types.ts`.

Hye-jin should open `ai-client.ts` for the agent integration and `chat-store.ts` for how chats are kept.